Plain statement and real challenge can coexist in one eval case, and an eval for a Claude API application should aim for both. A case whose only obstacle is confusing phrasing tests whether the model can work out what is being asked, which is a measure of deciphering the prompt. The suggested repair is a clearly stated problem that is demanding in itself. The audit check for this is that difficulty comes from the problem, not the prompt.